**Three namespaces want Claude API access: widen or duplicate?**

Teams running in `staging`, `batch` and `inference` may all ask to call Claude from the same Kubernetes cluster. Loosening the existing `subject_prefix` until it covers all three looks like the smaller edit, but it works against keeping each `match` block as narrow as the use case allows. With Workload Identity Federation (WIF), the better answer is three setups, where every namespace gets its own Anthropic service account and its own federation rule.